**Q: I remember that several Claude support chatbot benchmarks sit at 95 percent, but not which ones. Can someone list them and say how each is measured?**

Three task metrics share that figure.

Query comprehension accuracy should be 95 percent or higher. Review a sample of conversations and judge whether Claude correctly read the customer's intent, the critical next steps and what a successful resolution looks like.

Topic adherence aims for 95 percent of responses being directly related to the bot's subject, such as car insurance, or to the customer's specific query.

Escalation accuracy should also reach 95 percent or higher. It comes from the escalation efficiency metric, which compares conversations correctly handed to a human with those that needed a handoff and didn't get one.